**Save files first: preparing a Claude organization for HIPAA**

Files in chats, Cowork tasks, and Claude Code cloud sessions should be saved by the members who need them while those files can still be reached. The reason is an upcoming transition after which some files may no longer be available, and which organization settings can't undo. That transition is the Primary Owner enabling HIPAA for the Claude Enterprise organization.